An auction house's lot-description agent needs a one-line prompt change before a sale, but the update won't go out. The plan ends with `This plan cannot be applied:` and a reason, and the command exits with `refusing to apply`.

`ant apply`, the `ant` CLI command that syncs Claude API resources with repository files, stops this way when a resource it manages was edited, archived or deleted outside those files, in the Claude Console for example. Pausing or unpausing a deployment counts as such an edit, including an automatic pause after a failed run.

The developer reads the reason, asks colleagues whether they changed anything else, and then runs:

```bash
ant apply --force
```

`--force` overwrites the outside edit, or creates a replacement for an archived or deleted resource. The check comes first because the flag overwrites other people's changes too. It also doesn't unpause a paused deployment.